Before approving a new spreadsheet add-on for her warehouse team, an inventory supervisor asks two questions: who makes it, and can the team try it without paying first? The add-on is Autosheet, a plugin in the Claude marketplace that lets Claude run an agent directly in Google Sheets.

Autosheet is built by Talarian. Talarian is also the team behind GPT for Sheets – Autosheet, which, according to the Claude marketplace listing, has 7M+ installs on the Google Workspace Marketplace. That install count belongs to GPT for Sheets – Autosheet on Google's marketplace and is the listing's own figure.

As for trying it, new Autosheet accounts start with free trial credits. The supervisor can select "Add to Claude" on the listing, grant access to her Google Sheets through OAuth, and give Claude a prompt with the URL or ID of a stock spreadsheet that she can edit.